To get a live stream out of the Zoom Video SDK on Linux, a developer typically works through three stages: capture the raw audio/video, mux or encode it where that is needed, and push it to a destination that uses RTMP or WebRTC. Muxing means combining the audio and video into a single stream. This sequence is the one given in the Live Streaming (Linux) example, the file `linux/examples/live-streaming.md` within the video-sdk skill of the partner-built Zoom plugin for Claude in anthropics/knowledge-work-plugins on GitHub.